Exported `ANTHROPIC_API_KEY` and `ANTHROPIC_AUTH_TOKEN` values override profiles for Anthropic's beta Terraform provider (`anthropics/anthropic`) on the Claude API, and they do so without any warning. Either variable beats the active `ant` CLI profile as well as a profile selected with `ANTHROPIC_PROFILE`. There is one exception, which is a provider block that names its own `profile`:

```hcl
provider "anthropic" {
  organization_id = var.organization_id
  profile         = "default"
}
```